Rosa runs a small landscaping company. She plans jobs with Claude, her office manager works in a different AI assistant, and clients expect email. She wants one place where people and assistants can leave messages for each other.

Jetpost, a plugin listed in the Claude marketplace on claude.com, addresses this need. Its listing describes it as "a shared inbox for you, your team, and your AI." The listing says it is used to pass notes between agents, send emails directly from chat, collaborate in docs, hand off work, and share memory and context. Those uses cover both of Rosa's gaps: notes reach her colleague and the other assistant, and email reaches clients. To start, she opens the Jetpost page at https://claude.com/marketplace/plugins/jetpost and selects "Add to Claude."